**I mistyped the repo name in a marketplace validation call and the request still went through fine. How am I supposed to detect that?**

Read the report. The Claude Enterprise Plugins API returns content problems inside the validation report rather than as HTTP errors, so a repository or archive that cannot be read still produces a successful request with `valid: false`.

When nothing could be validated, `manifest_error` and `manifest_error_code` are set. That covers an unreadable source and a `marketplace.json` that is missing, malformed, or over a limit. `total_plugin_count`, the number of plugins `marketplace.json` declares, is `0` when the file could not be read. In Python:

```python
client = anthropic.Anthropic()

report = client.organization.plugin_marketplaces.validate_repository(
    repository_url="https://github.com/example-org/claude-plugins",
)

if not report.valid:
    print(report.manifest_error_code, report.manifest_error)
```